To read moderation verdicts on restaurant comments, the developer of a food-delivery app wrote a regular expression that digs a JSON fragment out of Claude's reply. The cleaner goal is to hand the reply straight to Python's `json.loads`.

Anthropic's `moderate_message_with_definitions` function, which checks a message against defined unsafe categories through the Claude API, handles this in the prompt. It asks for nothing except a JSON object, shows the three fields, and rules out markdown and code fences. Its f-string prompt ends this way, with braces doubled so that Python prints them literally:

```
Respond with ONLY a JSON object, using the format below:
{{
  "violation": <Boolean field denoting whether the message should be moderated>,
  "categories": [Comma-separated list of violated categories],
  "explanation": [Optional. Only include if there is a violation.]
}}
Do not include markdown formatting or code fences in your response.
```

Because `explanation` is requested only on a violation, the example reads it with `assessment.get("explanation")`.